Capitec's database guardrails, which send Claude to read replicas and pass its queries through a cost-checking proxy, protect 600 production Amazon Aurora PostgreSQL databases. Andrew Baker, Group CIO of the South African bank, said: "It can't drop tables, it can't delete, it can do nothing, and it cannot shock our ecosystem." He added, "We've never had an incident caused by AI to date."